**Which threads does the async tools setting reach?**

*My Claude Managed Agents session uses subagents, workflow runs and an advisor, plus outcome evaluation. If I enable async tools on the session, does everything inherit it, or only the main conversation?*

The answer lies in between. The session's `async_tools` setting, which lets the agent continue while tool calls run, applies to the primary thread, to subagents and to the threads of workflow runs. Calls from those threads that are waiting reach the session stream as they come, so your client sees them there. Two kinds of thread fall outside the setting: an advisor's thread and an outcome evaluation's thread. Enabling async tools on the session doesn't cover either of those.